# Worked Example: A Student's First Eviction Matter

This example follows a housing-clinic student using Claude for Law School Clinics, the `legal-clinic` plugin in Anthropic's claude-for-legal repository.

**Before the case.** The student runs `/ramp`, the interactive onboarding that teaches the clinic handbook the professor uploaded at setup. A fake intake, a practice draft and a research roadmap give low-stakes practice before any real case. A one-page reference card from `/ramp --card` lists the commands, what Claude can and can't help with, and verification habits.

**The memo.** Running `/memo` returns a scaffold with deliberate holes. Where a rule statement is a research gap rather than a conclusion, it shows `[RESEARCH NEEDED: ...]`. The application section shows `[STUDENT ANALYSIS: ...]` and the conclusion shows `[STUDENT CONCLUSION: ...]`. Both are blank by design, and the student's own reasoning fills them.

**The research.** To close the rule gap, the student runs `/research-start`. It returns leads and frameworks to verify and develop, and it explicitly does not offer legal citations as authoritative. The plugin's README describes that limit as an ethical safeguard and also a pedagogical feature: the student still learns to research and exercise judgment, only from a better starting place.

**The draft.** Next, `/draft` produces a first version of the eviction answer. Suppose the case notes omit a date that the document requires. The draft carries `[FACT NEEDED: ...]` at that spot, and the student must go and get the fact. Guessing is not allowed.

**Before anything leaves.** Like every output, the draft bears `[AI-ASSISTED DRAFT — requires student analysis and attorney review]`. That label exists for reviewers rather than clients, so it is removed before the document goes out.